**Q: I'm not technical, and I have to explain Claude's Skills feature to my colleagues next week. Is there a simple analogy I could use?**

Anthropic offers one itself: think of Agent Skills as custom onboarding materials. A skill is a folder of instructions, scripts, and resources that Claude can load when a task calls for it, and building one lets you package up expertise you already have. In Anthropic's words, this makes Claude "a specialist on what matters most to you."

One example Anthropic gives is an organization's brand guidelines. Put into a skill, that knowledge is something Claude can draw on when it is relevant to the task it is working on.